Among the actions in the Claude API's browser toolset, `javascript_exec` comes with a security warning: it runs with the page's full privileges. For that reason it should be used only in browser sessions that hold no credentials. The member is off by default. Turn it on through `configs` only when the executor that performs Claude's browser actions implements it and the task needs it:

```json
{"type": "browser_toolset_20260801", "configs": {"javascript_exec": {"enabled": true}}}
```